**For the browser and computer toolsets, do I have to list every member in `configs`? And is `{}` different from leaving it out?**

No on both counts. In the Claude Messages API, the browser toolset (`browser_toolset_20260801`) and the computer toolset (`computer_toolset_20260801`) each declare a family of members, such as `screenshot` or `key`, in a single `tools` entry. Their `configs` field is sparse: it is keyed by member name, and you add a key only for a member you want to override. Any member whose key is missing runs with its own defaults.

An absent `configs`, a null value and an empty object all mean the same thing, so these three entries are equivalent:

```json
{"type": "computer_toolset_20260801"}
{"type": "computer_toolset_20260801", "configs": null}
{"type": "computer_toolset_20260801", "configs": {}}
```